**Q: How do I get connector usage for one specific day?**

Pass the optional `date` query parameter to the Claude API's beta Get Connector Usage endpoint. The value is a UTC date in YYYY-MM-DD format:

```
GET /v1/organizations/analytics/connectors?date=2026-02-17
```

The earliest day you can request is 2026-01-01. At the recent end, data typically arrives with a 1-day lag, and the error for a too-recent date names the latest available day. Send either `date` or `starting_date` (which begins a date range), never both in one request. The endpoint serves organizations on a Claude Enterprise plan and needs an API key with the `read:analytics` scope.